**Do Claude Code settings edits need a restart?**

Usually they don't. Save a new rule under `permissions`, change `hooks`, or update a credential helper like `apiKeyHelper`, and the Claude Code session you already have open picks up the edit. An organization's policy delivered by MDM or the claude.ai console is an exception, because it arrives on a schedule and not at the moment someone saves it. Keys read once at startup, `effortLevel` for instance, are another. The immediate updates come from Claude Code watching user, project, local and managed settings files and reloading them on change.